An associate has been told to prepare the document that describes a client's business to prospective buyers. The client is a mid-sized healthcare company, and she is staring at a blank page. What she needs is a Confidential Information Memorandum, abbreviated CIM, and the Investment Banking plugin for Claude has a use devoted to drafting one.

That use is called CIM Builder. It is one of four example uses named on the plugin's Claude marketplace listing, and the listing's example prompt fits her assignment closely: "Draft a Confidential Information Memorandum for a mid-market healthcare company". The prompt names the document, the size of the business and its sector. She adds the Investment Banking plugin with the listing's "Add to Claude" link and then uses that wording to ask for the draft memorandum.